Michele Catasta is President & Head of AI at Replit, the platform for building ideas in natural language. At 16 he set out to make software open to everyone. A decade of research at Stanford and Google in training state-of-the-art models followed, all in service of that goal according to Anthropic's Problem Solvers page, and he then joined Replit.